**I thought good middleware heals errors invisibly. Mine gets past the Claude API's 400 about invalid thinking and returns a normal response. Why would the app need to hear about it?**

Your recovery rescued one request, and the change is still in the app's conversation history. On Claude models with preserved thinking, such as Claude Fable 5.2, that 400 error can follow a failed prefix check, which happens when a change to the system prompt, tools or an earlier message has made the later thinking invalid. An app that gets a clean response has no signal that its history holds such a change, and it might not be able to see edits made by your middleware at all. A library, proxy or gateway that recovers for a caller should report the recovery to that caller.